**Sorting an agent's tools by whether their results can arrive late**

Consider an agent with a custom `deploy_preview` tool, an MCP connector, a server tool, and programmatic tool calling switched on. Only one path lets a result come in later: Claude calling `deploy_preview` directly. If Claude's code calls that same tool, the answer has to be final, and neither the server tool nor the MCP connector can be deferred. The feature that permits the deferred path is async tools on the Claude Messages API, which works beside the other three with limits.